A Spanish teacher keeps hitting the cap on his standard free Claude account halfway through writing quizzes. Verifying as a US K-12 educator with his school email moves that account onto the Claude for Teachers plan, which is a free Claude for Teams plan for verified educators.

The plan's usage limits are above those of a standard free account and are enough for everyday classroom tasks such as lesson planning, quizzes, and parent communication. It also brings educator-specific terms and a data processing agreement.

He wonders whether waiting for his district to set up a Claude for Teachers organization would get him a bigger allowance. It would not change the amount: members of a district organization have the same rolling five-hour and weekly limits as someone on an individual Claude for Teachers account.